The maintainer of a real-estate listing generator wants each failed Claude API call to print a short machine-readable tag for monitoring. He needs that error handler not to break when an exception has no tag to read.

In the Anthropic PHP SDK, he catches `\Anthropic\Core\Exceptions\APIStatusException` and reads the string from its `type` property with PHP's nullsafe operator, `?->`. That operator yields null when `type` is null, where a plain `->` would attempt to read a property on nothing.

```php
try {
    $client->messages->create(...);
} catch (\Anthropic\Core\Exceptions\APIStatusException $e) {
    echo $e->type?->value;
}
```

The string sits in `value`, one step below `type`, and looks like `"rate_limit_error"` or `"overloaded_error"`. The `...` stands for the usual arguments, such as `model`, `maxTokens` and `messages`.